**Seeing how much went to sessions with no usable result**

An admin on a Claude Enterprise plan may want to know how many of a team's Claude sessions ended without anything usable, or were personal or off-topic, and what those sessions cost. Smart reports, which analyze a sample of a team's transcripts, answer this under the heading Inefficiencies. Expect totals only: the report gives a combined count and cost, and a viewer can't read summaries of these sessions or drill down into them.